Farid is designing the columns of an admin table that will show the key configs in his company's Anthropic organization. He needs to know what a record looks like before he has live data to inspect.

The example 200 response of the Claude API's List External Keys endpoint, `GET /v1/organizations/external_keys`, shows one external key object inside `data`:

```json
{
  "id": "ekey_01SDCCSbTxrXDpWc1phhtcfK",
  "attachment": {
    "type": "attached"
  },
  "created_at": "2024-10-30T23:58:27.427722Z",
  "display_name": "prod-us-key",
  "geo": "us",
  "provider_config": {
    "kms_arn": "arn:aws:kms:us-east-1:111122223333:key/abcd1234-5678-90ab-cdef-000011112222",
    "type": "aws",
    "region": "us-east-1",
    "role_arn": "arn:aws:iam::111122223333:role/anthropic-cmek"
  },
  "type": "external_key",
  "updated_at": "2024-10-30T23:58:27.427722Z",
  "user_profile_id": "uprof_01SDCCSbTxrXDpWc1phhtcfK"
}
```

That gives Farid nine top-level fields: `id`, `attachment`, `created_at`, `display_name`, `geo`, `provider_config`, `type`, `updated_at` and `user_profile_id`. Two of them, `attachment` and `provider_config`, are nested objects in this example, so his table has to flatten them. The values are sample data, and he treats them as a guide to format.